**`claude --debug-file` for Claude apps gateway login issues**

`claude --debug-file` produces the file needed to report a Claude apps gateway login issue. The developer runs the command, reproduces the problem, and sends the file plus the gateway's audit log for the same window.

```bash
claude --debug-file ./claude-debug.txt
```

An inference issue calls for different material: the model requested, the upstreams configured, and the gateway's audit log for the request. The debug file records hook and MCP server output from the developer's machine, and the audit log records developer identities. Review and redact both before posting to a public issue.